Getting an NDA in front of a person who can make the decision is the priority when a team's practice profile lacks attorney-reviewed NDA positions. In that case YELLOW (lawyer attention on specific items) is the appropriate result, and signature routing is off the table. To fix the gap, the user either sits down with commercial counsel and runs `/commercial-legal:cold-start-interview --full` to record positions, or sends the agreement for attorney review. Claude follows this handling under nda-review, the NDA triage skill in the commercial-legal plugin of Anthropic's claude-for-legal repository.